**Q: What do `auto_raise`, `scope` and `source` look like inside `spend_summary` on Claude API spend limit increase requests? Strings or objects?**

All three are objects in the example response of the beta endpoint `GET /v1/organizations/spend_limit_increase_requests`. The `auto_raise` object contains `expires_at`, `spend_limit_increase_request_id` and a nested `reverts_to` object. The `scope` and `source` objects each have a `type` and a `user_id`:

```json
{
  "auto_raise": {
    "expires_at": "2019-12-27T18:11:19.117Z",
    "reverts_to": {
      "amount": "50000",
      "type": "amount"
    },
    "spend_limit_increase_request_id": "spend_limit_increase_request_id"
  },
  "scope": {
    "type": "user",
    "user_id": "user_01WxYzAbCdEfGhJkMnPqRsTu"
  },
  "source": {
    "type": "user",
    "user_id": "user_01WxYzAbCdEfGhJkMnPqRsTu"
  }
}
```

The `amount` in `reverts_to` is a string.